Benchmarking a project's impact in PubMed draws on the scientist's own knowledge of the field. The user is asked to name papers worth analyzing as benchmarks, to suggest search terms that would surface the area's high-impact exemplar papers, and to identify any particular journals or authors whose framing they would like to emulate. Claude is instructed to ask for these three inputs in Phase 8 of Optimization Function Selection, a reference in the scientific-problem-selection skill of Anthropic's bio-research plugin.